Before letting students use AI tools on cases, a supervising attorney wants to be sure that they hear about the limits of each tool as well as its uses. The `ramp` onboarding skill in Anthropic's legal-clinic plugin (anthropics/claude-for-legal) builds that into Part 2 of its walkthrough, which goes through the six commands a student will actually use: `/client-intake`, `/draft`, `/memo`, `/research-start`, `/status` and `/client-letter`.

For every one of them, the skill tells Claude to explain three things: what the command does, what it explicitly doesn't do, and what the student verifies before relying on it.

Some limits are already stated in the skill's command table. The output of `/draft` is a starting point and not final, and the roadmap from `/research-start` holds leads rather than authoritative citations. Students reach this part by running `/legal-clinic:ramp`.